**`/threads/{thread_id}/events/stream` is not an endpoint**

`/threads/{thread_id}/events/stream` looks plausible but does not exist in Claude Managed Agents (beta header `managed-agents-2026-04-01`). It mixes two real paths. The `/events/stream` suffix belongs to the session-level stream, and a session thread's stream has no `events` segment:

```text
GET /v1/sessions/{session_id}/events/stream
GET /v1/sessions/{session_id}/threads/{thread_id}/stream
```

The first line streams at the session level. The second streams a single thread of a multiagent session.